A plant nursery's catalogue updater scatters `print` calls around its shell code. The lines have no timestamps, and one long file listing buries everything else.

For the Claude API's bash tool (`bash_20250124`), where the application executes Claude's commands in a persistent session, this Python wrapper keeps a tidier audit trail:

```python
import logging

logging.basicConfig(level=logging.INFO, format="%(asctime)s %(message)s")


def execute_and_log(session, command):
    logging.info("command=%r", command)
    output = session.execute_command(command)
    logging.info("output=%r", output[:200])
    return output
```

`session` is the application's bash session object, and `execute_command` runs one command and returns its output. The format string puts a timestamp before each message. The command is logged before it runs. Afterwards, `output[:200]` records only the first 200 characters, while the function returns the full `output` to its caller. These records go to `stderr` by default, so they need a file or logging pipeline to be kept.